# Decision guide: should your MCP App have a global entry point?

People can reach a connector's MCP App in Claude in two ways. They can ask Claude for it in a conversation, or, if one of the connector's tools is marked as a global entry point, they can open it from the **Artifacts** page (claude.ai/artifacts) and pin it to the sidebar. Work through these questions before you build.

**Does the app already render in Claude, from a remote connector?** Entry points are for developers in that position. If the app doesn't render yet, get that working first.

**How do people get your connector?**

| Connector type | Entry points possible? |
|---|---|
| Verified directory connector | Yes |
| Custom connector | Yes |
| Installed from a Community listing | No |

**Do your users qualify?** Their organization needs access to entry points, and each user needs the unified Claude experience, in which chat and Cowork are combined. Anyone outside these limits opens the app by asking for it in a conversation.

**How many tools should you mark?** More than one is allowed, and Claude can list an app for each marked tool. A tile for each isn't guaranteed: with many marked tools on one connector, some apps may not get a tile even when all conditions are met.

**Does marking a tool remove it from conversations?** No. Claude can still call that tool in any conversation where the connector is turned on. For that reason, write the tool's `description` so that it serves conversations too, not only launches from the Artifacts page.